To see how token usage breaks down by dimension over a range of dates, the Claude API offers a route among its beta organization analytics endpoints. The request uses GET, and its path is shown here:

```
GET /v1/organizations/analytics/usage
```

Anthropic's API reference lists this operation on its Usage page, under the title "Get Token Usage By Dimension".